Hard-blocking an organization plugin in Claude Enterprise takes an org-wide preference of "Not available," with access then granted only to the intended groups. Hiding it for one group isn't reliable, because group plugin access picks the most permissive setting; it is designed to give teams tools rather than to enforce security. This contrasts with group spend limits, where "When members have more than one limit," formerly named "Member limit from groups," determines whether the highest or lowest value applies.